"Do I have any unread voicemails?" is the kind of plain question a person can put to Claude and have answered from their own RingCentral account. "Who called me yesterday?" and "Find my texts with Alex" work the same way. According to the Claude marketplace listing, the plugin that can pull the relevant information for such questions is RingCentral Phone.